# Decision guide: next steps when a Claude Code mod's setting doesn't apply

A Claude Code mod is a module of hooks, and its `settings.read` hook can return values when Claude Code reads settings. Use these questions when such a value has no effect.

**Does the transcript show nothing?** Go to the debug log. Claude Code records there every module it loads or refuses, every hook that fails, and every result it refuses.

**Which flag should write the log?** Start Claude Code from the shell with `--debug` for a single look. Choose `--debug-file <path>` when you want to name the file, as you will when comparing several sessions.

**Does the log say `settings.read: refused to the engine`?** Search your code for the reason shown in the line's parentheses. A match means that your own hook refused. With no match, test your other mods by elimination: turn one off (or ask your administrator to, for a mod your organization deployed), then restart with a path you haven't used yet, followed by the flags the session started with:

```bash
claude --debug-file ./settings-read-2.log
```

Search that file for `refused to the engine` and act on the result:

| Result of the search | Decision |
| :- | :- |
| The line is present and other mods remain on | Turn off the next mod and repeat with a new path. |
| The line is gone | The mod you turned off last refused the request, so leave it off. |
| The line is present and no other mod is left | Move the keys your hook returns into a settings file. |

The last row works because settings file values continue to apply while the refusal line appears.